**Q: So `npm install` in the Long-Horizon Coding Agent demo's `infrastructure` folder keeps giving me HTTP 401. I even passed `--registry https://registry.npmjs.org` and nothing changed. What am I missing?**

The lock file is overriding your flag. LEARNINGS.md in anthropics/riv2025-long-horizon-coding-agent-demo explains that the checked-in `infrastructure/package-lock.json` had `resolved` URLs pointing at an internal npm registry. A lock file's `resolved` fields take precedence over the registry you name on the command line, so npm kept requesting packages from the internal registry and failed with HTTP 401.

To fix it, delete the lock file and let npm regenerate it against the public registry:

```bash
rm infrastructure/package-lock.json
cd infrastructure && npm install
```